A proposal, dashboard, slide deck or web page made with Claude can be given a permanent URL that other people open. The user tells Claude to generate the document into a shareable address, and the result is described as a secure link whose use can be tracked. This capability is claimed in the Claude marketplace listing for the Docfarm plugin, which performs the conversion.